**Color rounding in a Claude Code mod's `Raster`**

A `Raster`, the grid of colored character cells that a Claude Code mod draws in the terminal, rounds each color to a smaller palette. The value that the mod gives a cell is therefore not always the value that appears on screen. For example, a cell colored `0x2e7d32` draws as `#337733`. A mod should not rely on a `Raster` to preserve exact colors.